The `id` attribute of `anthropic_beta_memory_store`, the Anthropic Terraform provider's resource for a workspace-scoped container of agent memories, is a read-only String holding the store's unique ID. It takes the form `memstore_...`. This ID is the value used to attach the store to a session, where the store is mounted as a directory that the agent can read and write.